The Claude for Financial Advisors disclosure sets conditions on how outputs and third-party content may be used. Outputs are not intended for direct distribution to clients, investors or the public without any review and approval required by the user's firm. Content obtained from third-party providers remains subject to the applicable third-party terms and restrictions.